**Briefing: the Shipt plugin for Claude**

Shipt is one of the plugins listed in the Claude marketplace. Its page is at claude.com/marketplace/plugins/shipt, and the page carries an "Add to Claude" button for adding the plugin. The listing introduces Shipt in a single line: "Groceries and more, delivered same-day from your favorite local stores." That line is the listing's own description of Shipt, and it sets out three points. The goods are groceries and more, delivery is same-day, and the items come from local stores.

**What the listing says the plugin does**

According to the listing, Shipt helps users do four things through Claude:

1. Find available grocery retailers.
2. Browse products.
3. Build and edit a private cart.
4. Continue checkout in the Shipt shopping experience.

The wording of the last item is specific about where checkout happens. A user who has assembled a cart continues to checkout in the Shipt shopping experience. The third item covers both creating a cart and changing it afterward, and the listing calls that cart private.

**Tools**

Under the heading "Tools", the Shipt listing has two entries. One is named Browse and the other is named Shop. The listing gives these two tools by name only, so the four activities above are its account of what the plugin helps a user accomplish.